**Self-test: true or false on Claude API thinking blocks, budgets and caching**

Decide on each statement before reading the answer beneath it.

**1. With thinking in use, a thinking block is the only thinking-related block that a Claude API response can hold.**

False. Redacted thinking blocks are a second kind, and they can appear alongside ordinary thinking blocks. Code that reads responses should recognize both.

**2. Summaries and signatures are something an application adds for its own bookkeeping.**

False. Both belong to the way thinking and redacted thinking blocks work in a response, and Anthropic documents them together with those blocks.

**3. A question about a thinking budget is a question about extended thinking.**

True. Budget rules are part of extended thinking on the Claude API. The same body of rules covers three neighboring subjects: which models support extended thinking, interleaving, and turn structure.

**4. Once a prompt is cached, using thinking cannot disturb the cache.**

False. The prompt cache can be invalidated while thinking is in use. The causes of invalidation are laid out together with thinking's context rules.

**5. An application that uses extended thinking has additional caching rules to read.**

True. Extended thinking carries caching rules of its own, so a developer who has studied only the general thinking rules on cache invalidation has not yet seen all that applies.

**Using the results.** A miss on statement 1 or 2 points to the response side: study the two block kinds, their summaries and their signatures. A miss on 3, 4 or 5 points to the extended thinking rules and to the rules on context and caching.